**Vocabulary for the Managed Agents reference custom tool loop (TypeScript)**

Claude Managed Agents sessions, reached through `client.beta.sessions` in `@anthropic-ai/sdk`, can call custom tools, which are tools that your own client executes. The reference custom tool loop is Anthropic's TypeScript starting point for answering those calls in a client that real users depend on. These terms describe how it works.

**Call state.** Where a given tool call stands. The loop derives it from the session's own events, so it can reconnect or start again in a new process. Work that was in progress when a process died is done again after the restart, so tools have to tolerate being repeated.

**Decision.** The first processed `user.tool_confirmation` event for a call. It counts no matter who sent it: this process, an earlier run of it, or another client. An allow also ends an approval prompt that is still open. Because the sender is not considered, API keys, Claude API access tokens and a self-hosted worker's cloud credentials must stay away from any script that could use them to approve its own call.

**`callTool` and `approvedByUser`.** Two functions that you write. One runs a tool and the other asks a person. Both receive the tool name, the input and an `AbortSignal`:

```typescript
const approved = await approvedByUser(call.name, call.input, signal);
text = await callTool(call.name, call.input, signal);
```

**Signal.** The `AbortSignal` in the third position. Each function should stop its work when the signal aborts.

**Side-by-side handling.** The loop answers several calls at the same time instead of working through them one after another.

**Retried send.** When posting an event to the session fails, the loop tries again. It drops a send only when a retry can't change the answer, for example because the session was archived, and it throws on a 401 or 403.